A Ruby application that calls the Claude API from multiple threads needs to know which SDK objects tolerate concurrent use. In the Anthropic Ruby SDK, most classes do not guard their internal data structures with locks unless that is stated for the class. The object that is safe across threads is an instance of `Anthropic::Client`. If the process forks, that same client is safe only when none of its HTTP requests is still in flight.